A lawyer trained abroad is preparing for an American license. Answer keys frustrate her because they announce that a choice is right without saying whose law makes it right.

The `bar-prep-questions` skill in the Law Student plugin of Anthropic's claude-for-legal repository tells Claude to classify every question by the body of rules that applies and to state the result. There are two classes.

General, federal or majority-rule questions cover MBE-style items, federal courts, the Federal Rules of Evidence, the Federal Rules of Civil Procedure, constitutional law and the common-law core. For these, the correct answer is the Uniform Bar Exam (UBE) or majority rule.

Jurisdiction-specific questions cover California professional responsibility, California evidence, community property, the Louisiana civil code and NY Law Exam topics. For these, the correct answer is the rule of the student's jurisdiction.

The skill's reason is that rules "correct" on one exam are "wrong" on another.